**Q: I'm new to the S&P Global tear-sheet skill. If I ask for a banking profile and don't name any comparable companies, where do the peers come from?**

A: The skill's Investment Banking / M&A reference tells Claude to use the competitors tool to identify 3-5 public peers, pull their multiples and operating metrics, and add them to the Trading Comps table. Had you supplied comps yourself, each one would get its own column. Peer columns are expected either way, since the reference considers a company-only comps table incomplete for any banking use case. There is a fallback: if peer queries have been attempted and only the company's own multiples are available, those are shown and selected peer names are listed below the table. For a private company, Trading Comps is skipped altogether.